**Can I see which members use each plugin?**

*Hi! Our plugin report gives me totals, but I'd love to know who is behind them. I looked for a user field in the response and there isn't one.*

It only appears on request. The Claude API's beta Get Plugin Usage endpoint (`GET /v1/organizations/analytics/plugins`) includes `user_id` in a row solely when you group by it, so add `group_by[]=user_id` to the query. Each grouped row then carries a tagged user identifier such as `user_...`. That same tagged form is what the `user_id` dimension of `filter[]` accepts, which lets you narrow a later request to one member. Grouped results paginate through `next_page` just like ungrouped ones.